**Support desk: "It works on my colleague's laptop" (C# and TypeScript on Amazon Bedrock)**

These checks apply when an application calling a Claude model numbered 4.6 or lower on Amazon Bedrock's `bedrock-runtime` endpoint runs on one machine and fails on another.

**Check 1: credentials.** Run `aws sts get-caller-identity`. If it doesn't succeed, confirm that the AWS CLI is `2.13.23` or newer and redo the credential setup, using either the AWS configure command or the **Command line or programmatic access** directions in the AWS dashboard. An AWS account with programmatic access is a prerequisite.

**Check 2: a 400 response.** Compare installed SDK versions on both machines. The latest Anthropic SDK defaults to API version `2026-10-21`, Bedrock requests included, and models numbered 4.6 or lower don't support that version on Bedrock. Sending it can produce a 400 error. These commands install releases from before that version:

```bash
# TypeScript
npm install @anthropic-ai/bedrock-sdk@0

# C#
dotnet add package Anthropic.Bedrock --version 0.14.1
```

In TypeScript, the `@0` suffix holds the package at major version 0. In C#, look also for a reference to the `Anthropic` package, which has to remain below version 13.

**Check 3 (C# only): the region.** `Anthropic.Bedrock` 0.14.1 can't use the region stored in the AWS configuration file. A colleague whose shell defines the `AWS_REGION` environment variable has what this version needs, and the failing machine must set it as well.

**Check 4: only the model listing fails.** Anthropic's example for listing available models depends on AWS's Bedrock client, a separate install: `npm install @aws-sdk/client-bedrock` for TypeScript, `dotnet add package AWSSDK.Bedrock` for C#.